After each stand-up, a product manager pastes Claude's meeting recap into two places: his personal notebook and the notebook that his team shares. He wants Claude Desktop to write both pages directly.

The local Microsoft 365 connector has two OneNote write scopes (Microsoft Graph permissions), and they differ by whose notebook is involved. `Notes.ReadWrite` enables creating, updating, and deleting pages in the user's own notebooks. `Notes.ReadWrite.All` enables the same actions in the notebooks of a team, a SharePoint site, or another user, so the shared notebook calls for that one.

His administrator grants admin consent in Microsoft Entra before listing a OneNote scope in the entry's `scope` field, because an unconsented one makes the whole token request fail with `AADSTS65001`. These scopes require Claude Desktop 19.9903.0 or later, and earlier versions reject the whole entry. OneNote isn't available where `azureCloud` is `us-gov-high` or `us-gov-dod`.